**Types of Claude Code hooks**

Claude Code hooks, which are handlers fired on lifecycle events, come in several types: command, HTTP, `mcp_tool`, prompt and agent. Every type is triggered deterministically. Execution is where they differ. Command, HTTP and `mcp_tool` hooks also execute deterministically, while prompt and agent hooks use Claude's judgment rather than a set of rules to determine their output. Anthropic drew this distinction in its June 18, 2026 article "Steering Claude Code."